The `/ip-legal:fto-triage` skill in Anthropic's claude-for-legal ip-legal plugin does not construe patent claims, meaning that it does not settle what a claim term covers. Sometimes construction is dispositive, in that the reading of one term decides whether the product maps onto the claim. In that situation the skill has Claude flag the term and set out both plausible constructions in the freedom-to-operate triage. It does not pick one of them.